`sso_login_failed` and `magic_link_login_failed` form the failed sign-in group of copied activities in the Compliance API Activity Feed. The original is recorded once for the parent organization, and a copy (a separate entry with its own `id`) is recorded for each linked organization of the member who has that email address. A key restricted to one of those organizations returns its copy, while a parent organization key never returns copies. Failures from before December 2026 were not copied.